**Briefing: the Tiller plugin in the Claude marketplace**

Tiller is listed as a plugin in the Claude marketplace, at claude.com/marketplace/plugins/tiller. The entry carries the one-line summary "Connect to your transactions in your Tiller spreadsheet" and an "Add to Claude" link that opens in a new tab.

*Purpose.* The plugin gives Claude access to the transactions held in a user's Tiller spreadsheet. The listing states the reason in its own words: "This allows Claude to access your transactions in your Tiller spreadsheet so that you can ask Claude questions about your spending." The data involved is the user's transactions, the place it lives is the user's Tiller spreadsheet, and the intended activity is asking Claude about spending.

*Tools.* Under the heading "Tools", the Tiller listing names four:

- `list_categories`
- `list_spreadsheets`
- `query_transactions`
- `update_transactions`

Each name pairs a verb with an object. Three verbs occur (list, query and update) and three objects occur (categories, spreadsheets and transactions). The verb "list" is used twice, once for categories and once for spreadsheets. The object "transactions" is also used twice, once with "query" and once with "update".